About 4 minutes is how long Claude's code waits for a tool result before giving up during programmatic tool calling, the Claude API feature where code in a code execution container calls a developer's tools. An application should therefore return every result at the earliest moment, and a slow tool may need a faster implementation. Scheduling replies against the paused response's timestamp is a mistake: by the time shown in `expires_at`, the call has already timed out.